Lena's team ships several internal plugins, each carrying a few skills, and she wants usage totals per plugin. Her script guesses the parent plugin from patterns in skill names and often gets it wrong.

Rows from the Claude API's Get Skill Usage endpoint include `plugin_id`, the ID of the plugin that the skill came from, in the form that the Plugins API returns it. Lena can group rows on that field in her own script and match the IDs against Plugins API results. The endpoint belongs to the beta organization analytics API, is available on a Claude Enterprise plan and requires an API key with the `read:analytics` scope.

```
GET /v1/organizations/analytics/skills?date=2026-06-23
```

The field is null when the plugin isn't known, and it is null for Anthropic's plugins. Her script needs a separate bucket for those rows, since a null does not prove that a skill came from no plugin.